**A colleague told me to run `claude import`, but my Claude Code is signed in through the company's Claude apps gateway and I can't use it. What am I missing?**

You aren't missing a step. Some Claude Code features depend on the CLI fetching feature flags, and the CLI skips that fetch on sessions connected through the Claude apps gateway, the self-hosted service between Claude Code and your organization's model provider.

Any feature that needs feature-flag fetching is therefore unavailable on a gateway session. Both `claude import` and the `/import` command fall into that group. They are examples and not the complete list, so other flag-dependent features are turned off for the same reason.